**`maxTokens` and long non-streaming requests in the Anthropic Java SDK**

`maxTokens` should not be set to a large value on a request that does not stream. The risk lies in the network: some networks might drop a connection that has been idle for a while, and the Claude API request can then fail or time out with no response from Anthropic. The Anthropic Java SDK pings the API periodically to keep the connection alive, which reduces the impact of such networks. For longer-running requests, consider streaming.